Uploads from a Cowork task to `github.com`, `registry.npmjs.org`, `registry.yarnpkg.com` and `crates.io` are usually blocked, but Claude Desktop skips that block in one kind of deployment: when an organization runs it with its own model provider. Cowork's ordinary network settings no longer decide what shell commands can reach in that case. What replaces them is the list of allowed hosts that the organization's admin maintains.